Someone who wants Claude to work with financial data and research on public companies, with links back to sources, can find a plugin for that purpose in the Claude marketplace. Its listing sums up the offer as "Source-linked public-company financial data and research through the production Fiscal.ai MCP." The plugin is named Fiscal.ai, and its page is claude.com/marketplace/plugins/fiscal-ai.